**`curl in Git Bash can garble the non-ASCII characters`**

This Claude Code warning concerns `curl` commands in Git Bash that carry non-ASCII text, meaning characters outside the ASCII set, which `curl` can garble there. The fix is to ask Claude to pipe the non-ASCII text into `curl` with `echo`. The resulting command has this general shape:

```
echo "<non-ASCII text>" | curl <arguments>
```